**I passed my struct as the schema in Claude's Go SDK, and now I'm searching the returned message for the parsed value. Where is it?**

It's already in your variable. With the beta struct-as-schema feature for structured outputs (JSON responses that follow a schema), you hand the SDK a pointer, and it unmarshals the response into that struct:

```go
var contact ContactInfo
_, err := client.Beta.Messages.New(context.Background(), anthropic.BetaMessageNewParams{
	Model:     anthropic.ModelClaudeOpus5_6,
	MaxTokens: 1024,
	Messages: []anthropic.BetaMessageParam{
		anthropic.NewBetaUserMessage(anthropic.NewBetaTextBlock("Extract the key information from this email: ...")),
	},
	OutputConfig: anthropic.BetaOutputConfigParam{
		Format: anthropic.BetaJSONOutputFormatParam{Schema: &contact},
	},
})
if err != nil {
	panic(err)
}
fmt.Printf("%#v\n", contact)
```

`ContactInfo` is your schema struct. Because the data lands in `contact`, the message can be discarded with `_`, but check `err` before you use the struct.